**Q: I'd like the cursor to start in my text field when my Claude Code mod's pane opens. I was going to set `autoFocus: true` on the field and `autoFocus: false` on everything else. Right approach?**

Half right. Add `autoFocus: true` to the control that should have the focus when the pane opens, and leave the prop off the others. It accepts only `true`, so don't pass `false`.

```javascript
const { Input } = $.ui.resolve(e)
return Input({
  key: 'new-note',
  label: 'Note',
  value: '',
  autoFocus: true,
  onSubmit: async (value) => {
    // handle the text
  },
})
```

That JavaScript belongs in the pane's `ui.render` hook. In the VS Code extension, `autoFocus` does nothing: the control draws as if you had left the prop out, and you don't need to change your code for it.